On the Docker Compose first host of a Claude Enterprise MCP tunnel, a certificate authority (CA) that setup created is replaced from the deployment directory. The `setup` service and `.env` must already match the reference deployment, aside from your own values, forward proxy lines and any `COMPOSE_PROJECT_NAME` line. Run `sudo rm data/ca.crt data/ca.key`, an irreversible deletion after which nothing renews the server certificate until setup passes. Without delay, paste the setup token into this prompt and look for `init completed successfully` at the end of the log:

```bash
(
  printf 'Setup token: '; read -rs API_TOKEN; echo
  export API_TOKEN
  docker compose run --rm -T -e API_TOKEN setup </dev/null
)
```